After a merger, Owen's laptops receive Claude Code policy from two places: a device-management profile from one IT group and a JSON file from the other. He needs to decide whether one should win or both should count.

The Claude Code setting for this decision is `managedSourcesBehavior`. A managed source is a channel that delivers organization policy, such as an MDM profile or a managed settings file. When more than one reaches the same machine, this key decides what Claude Code does with the others.

It takes two values. `"first-wins"`, the default, selects one source by rank and ignores lower-ranked ones, apart from keys read from every admin source (remote settings, MDM or OS-level policy, and managed settings files). `"merge"`, which requires Claude Code v2.1.242 or later, combines every admin source that delivers a policy key. Both values rank the sources identically.